`user:read` is a Zoom classic OAuth scope described as "View your user information". The Zoom plugin for Claude, in the anthropics/knowledge-work-plugins repository, lists 15 associated APIs for it in `partner-built/zoom-plugin/skills/oauth/references/classic-scopes.md`. They are Get a user, List users, Get user summary, Get user settings, Get user permissions, Get a user presence status, Get a user's token, Check a user email, Check a user's PM room, List user assistants, List user schedulers, List a user's collaboration devices, Get collaboration device detail, Get meeting summary templates and Get Meeting Template detail.